A runbook at a car-rental company describes, click by click, how a former teammate brought the company's own encryption key into Claude Platform through the Claude Console. The developer now maintaining the booking assistant wants to turn those clicks into Python and needs to know which call matches which button.

For a customer-managed encryption key (CMEK), two Console actions have direct Admin API equivalents:

| Claude Console | Admin API action | Python SDK call |
|---|---|---|
| **Add key** | Create the external key | `client.organization.external_keys.create(...)` |
| **Verify** | Validate the external key | `client.organization.external_keys.validate("ekey_<id>")` |

The `ekey_<id>` value is the external key ID that the create call returns. A third call, which can't be undone, attaches the key to a workspace. This mapping applies to Claude Platform; Claude Enterprise, Claude Platform on AWS, and Claude Models on Google Cloud (Anthropic managed) have separate CMEK setup steps.